Matching files that end in .env takes `\.env$`, and catching "eval(" or "exec(" takes `(eval|exec)\(`. For "rm -rf" the expression is `rm\s+-rf`, and for "console.log(" it is `console\.log\(`. The building blocks include `|` for OR, `\.` for a literal dot, `\s` for whitespace, `\d` for a digit, `[abc]` for a character class, `+` for one or more and `*` for zero or more. This is Python regex syntax, which the `pattern` field of a hookify plugin rule uses.